**Q: Our unit tests never notice when a change makes the Claude API discard earlier reasoning. Can the build pipeline catch it?**

Yes, with a replay job. On models with preserved thinking, such as Claude Opus 5.5, the `signature` on a thinking block records the `system` prompt, `tools` and messages before it, and editing any of those in a later request invalidates the block. Save one multi-turn capture for each traffic class (each distinct kind of traffic your app sends) and have CI replay them with this setting:

```
prefix_mismatch_behavior: "error"
```

A commit that starts rewriting content already sent then gets a 400 during the replay, and the build fails. CI is where `"error"` belongs; keep it out of production while any measured cause of mismatches remains unfixed.